**Worked example: from a deadline list to an essay plan with Studytote**

This example follows an imagined university student, aged 20, who uses the Studytote plugin from the Claude plugin marketplace on claude.com. The student falls within the audience that the plugin's listing states, which is university and adult learners aged 18+. The listing describes Studytote as dealing with homework, assignments and exams from the learner's own courses, plus flashcards, quizzes, exam prep and study plans.

**The setup.** The plugin connects the Studytote MCP server, its link to studytote.com. It also adds five study-coaching skills, named assignment-coach, exam-prep, flashcard-review, study-coach and whats-due. Two of them appear in this example.

**First request.** The student types "what homework do I have". That phrase, like "what's due", is one of the requests for which whats-due is intended. By its description, the skill looks across all of the student's courses and shows which homework, assignments, quizzes and exams are due soon. It also indicates what to start first.

**Second request.** Suppose an essay is the item to begin with, and the student asks about it. A question about a specific piece of work, whether an assignment, an essay or a lab report, is the case for assignment-coach. The listing assigns this skill three kinds of help: understanding the task, understanding its rubric (the marking criteria) and working out how to plan it.

**The limit.** The listing says that assignment-coach gives this help "without doing the work for them". In this example, the skill helps with understanding and planning the essay, and the student writes it.